**`evals/evals.json` in skill-creator**

`evals/evals.json` is the file where the skill-creator skill (anthropics/claude-plugins-official) saves the test cases for a skill. It has a `skill_name` and an `evals` array, and each entry holds `id`, `prompt`, `expected_output` and `files`:

```json
{
  "skill_name": "example-skill",
  "evals": [
    {
      "id": 1,
      "prompt": "User's task prompt",
      "expected_output": "Description of expected result",
      "files": []
    }
  ]
}
```

Only the prompts are written at first. Assertions, the checks evaluated against a run's outputs, are drafted later while the runs are in progress. The full schema, including the `assertions` field, is in `references/schemas.md`.